**How helpful are the validation errors on Claude's organization webhooks API? I want to show them to the person filling in our admin form.**

They carry enough detail to pass along. In this beta Admin API, bad input comes back as a `400`. When the `url` breaks the endpoint field rules, or a create request lists no event types, the message says what's wrong. When `enabled_events`, the list of event types the endpoint receives, contains a type that organization webhook endpoints don't accept, the message lists the types that are accepted, such as you'd need to correct a typo in `external_key.failed`. Keep in mind that the empty-list error applies to create requests. In an update, an empty `enabled_events` list leaves the endpoint with the event types it already had.